"Will this token go out on every call to that server?" a developer at a youth-soccer league asked. The league's scheduling server answers fixture lookups and roster edits at the same address, and Claude only needs fixtures.

With the Claude Tag API (beta, Claude Enterprise organizations only), two fields on a Bundle credential decide where it is sent. `allowed_hosts` is required: a list of strings naming the hosts that get the credential. `path_prefixes` is optional: a list of strings naming the paths that get it. The default matters here, because leaving `path_prefixes` out means every path gets the credential.

So the answer to the question is yes if only the host is listed. To narrow it, the developer puts the scheduling server in `allowed_hosts` and adds the fixture paths to `path_prefixes` in the same request.